Finding out that a customer dropped your app is your product's job, because Anthropic sends you no word of it. You can react, looking into the cause once a request is refused and confirming the link status. You can check just in time, as the customer begins an action that bills them. Or you can go through all customers on a schedule. The event you're watching for is an unlink made on the customer's Linked platforms page, available to them at any time under Linked billing in the Claude Platform OAuth beta.